# Setting up Claude Security on Microsoft Foundry, in order

The Claude Security plugin's GitHub Action scans code for vulnerabilities and can use Microsoft Foundry as its model provider. The work proceeds in five stages.

**First, the resource.** Pick a Foundry resource and project in a region that serves Claude, such as East US 2. Verify the name and region, since the portal can pick its own. The job's role will be able to call every model in the resource. Turn off the resource's API keys with `disableLocalAuth` if nothing else uses them.

**Second, the models.** Deploy `claude-fable-5-2`, `claude-sonnet-5` and `claude-opus-4-8` under those exact names, accepting the Marketplace terms at the first deployment.

**Third, the identity.** Create a Microsoft Entra application for this job alone, adding its service principal with `az ad sp create` when using the CLI. Add a federated credential for each full OIDC subject (`<subject>:pull_request`, and `<subject>:ref:refs/heads/<branch>` per scheduled or manual branch, where `<subject>` is the repository's subject prefix). The issuer is `https://token.actions.githubusercontent.com` and the audience is `api://AzureADTokenExchange`.

**Fourth, the role.** Run `az role definition create` for a custom role whose only data action is `Microsoft.CognitiveServices/accounts/AIServices/providers/action`, and assign it on the Foundry resource alone. Avoid the Foundry User role, which can also read the resource's API keys.

**Last, the workflow.** Save the application's IDs as `AZURE_CLIENT_ID` and `AZURE_TENANT_ID`, add `id-token: write` to `permissions`, and use these steps:

```yaml
      - uses: azure/login@v2
        if: github.event.pull_request.head.repo.full_name == github.repository || !github.event.pull_request
        with:
          client-id: ${{ vars.AZURE_CLIENT_ID }}
          tenant-id: ${{ vars.AZURE_TENANT_ID }}
          allow-no-subscriptions: true

      - id: claude-security
        uses: anthropics/claude-plugins-official/plugins/claude-security
        with:
          use_foundry: "true"
          foundry_resource: your-resource-name
          default_sonnet_model: claude-sonnet-5
          default_opus_model: claude-opus-4-8
```